**Clicking a command or file suggestion in Claude Code**

You can choose a suggestion with the mouse in Claude Code: move the pointer onto a row to highlight it, then click to accept it. This works for the command suggestions that appear after `/` and for the file suggestions that appear after `@`. The renderer that provides this hover-and-click behavior is fullscreen rendering.